# How to Catch a Report That Looks Right but Is Wrong

The report-builder skill in Anthropic's Small Business plugin, which produces recurring reports for small business owners, guards against plausible but mistaken numbers at two points: before any data is pulled and after the metrics are computed.

**Before building: settle two definitions**

The skill names two questions that are worth putting to the owner almost every time.

- Which window does each run cover: calendar month, trailing 30 days, or month-to-date?
- What is a figure such as "labor percent" divided by: revenue or total costs?

The stated reason is that errors here give a report that appears correct and is quietly wrong, an outcome the skill ranks as worse than asking.

**After computing: run four checks before showing results**

1. **Inspect the period boundaries.** A partial current month set against a full prior month always looks like a collapse. Compare like-for-like, or label the partial period explicitly.
2. **Look for double-counting.** A Shopify order and the Stripe settlement for it represent one sale. Where both sources are connected, choose one as the revenue source and note which.
3. **Keep empty groups visible.** A location with no sales in the period should be listed with a zero. A row that disappears reads as a data problem.
4. **Tie the totals.** Add up the grouped rows and compare them with the total. If they don't sum to it, say so instead of publishing a number that can't be defended.

For further detail on failure modes, the skill directs Claude to read `reference/gotchas.md`.